**Image Enhancer plugin: it's just one connector, right?**

No, it has two parts. The Image Enhancer plugin in the Claude marketplace, which sharpens and restores blurry, noisy or old photos from your MegaScenes library, lists a connector and a skill under "What's included". The connector is called Megascenes Image Enhancer, and it connects to megascenes.com. The skill is named `image-enhancer`, and it is meant for requests to enhance, unblur, restore or sharpen such a photo. So the connector is only half of the package, and the `image-enhancer` skill is the other half.